The `/architecture` skill in Anthropic's Engineering plugin (anthropics/knowledge-work-plugins) gives Claude extra instructions that apply only when certain connectors are available. If a knowledge base is connected, written as the placeholder `~~knowledge base`, Claude is told to search for prior Architecture Decision Records (ADRs) and design docs and to find relevant technical context. If a project tracker is connected, written as `~~project tracker`, the instruction is to link to related epics and tickets and create implementation tasks.